`kubectl scale` with `--replicas=0` begins the shutdown of a Helm-installed tunnel stack when you remove a Claude Enterprise MCP tunnel. `kubectl wait` then allows up to 330 seconds for the gateway pods to be deleted, and `helm uninstall` runs only if that wait succeeds.

```bash
kubectl -n mcp-tunnel scale deployment/mcp-tunnel --replicas=0
kubectl -n mcp-tunnel wait --for=delete pod --timeout=330s \
  -l app.kubernetes.io/instance=mcp-tunnel,app.kubernetes.io/component=gateway &&
  helm uninstall mcp-tunnel -n mcp-tunnel
```

After a timeout, look for a stuck pod with `kubectl -n mcp-tunnel get pods` before you repeat the commands.